**We hop through a bastion to reach our dev boxes, and Claude Desktop reports "Proxy or jump host didn’t connect". How do I find out why?**

Select **View details** on the error. For `Proxy or jump host didn’t connect`, and also for `Check the proxy or jump host for <host>`, Claude Desktop shows the output of the jump host or `ProxyCommand` there. Your bastion is the jump host, the machine between your computer and the remote one.

When that output doesn't reveal the cause, try the SSH connection in a terminal on your computer. Run the `ssh` command shown under **View details** if there is one. On Windows, use PowerShell, because Desktop doesn't use the `ssh` in Git Bash or WSL.